**The admissions criterion in claude-for-legal's internal-investigation skill**

The internal-investigation skill in the employment-legal plugin of Anthropic's claude-for-legal repository has a pull criterion, number 4 of seven, for admissions. It tells Claude to surface any document in a batch that contains an explicit or implicit admission, which means adding it to the investigation log as an entry. The skill gives four example phrases: "I shouldn't have," "I know how this looks," "don't put this in writing," and "delete this."